Sending a greeting to `claude-opus-5-6` from TypeScript means gathering the model name, the list of messages and a `max_tokens` value into one object and awaiting the response.

```typescript
const client = new Anthropic();

const message = await client.messages.create({
  model: "claude-opus-5-6",
  max_tokens: 1024,
  messages: [{ role: "user", content: "Hello, Claude" }]
});
```

The method doing the work is `client.messages.create()` from the Anthropic TypeScript SDK, the library for the Claude API. Explicit annotations are available for both sides: `Anthropic.Message` describes what comes back, and `Anthropic.MessageCreateParams` describes what goes in.